An embedded-systems lead named Kwame wants his own scripts to run at three moments: when a coding session opens, when someone sends a prompt, and when the session closes. His team runs different Claude Code versions, so he needs to know which release supports what.

Claude Code provides hooks, commands tied to named events, and it added these three events in separate releases. The UserPromptSubmit hook arrived in version 1.0.54, a release that also added the current working directory to hook inputs. The SessionStart hook, meant for new session initialization, came in version 1.0.62. The SessionEnd hook was introduced in version 1.0.85.

For Kwame, a teammate on 1.0.54 has only UserPromptSubmit of the three, one on 1.0.62 also has SessionStart, and all three are present from 1.0.85.